**Our services are polyglot and I'd like to set the project and workspace in code. What are the option names in each SDK for Claude Models on Google Cloud (Anthropic managed), and do env vars override them?**

Code takes priority: a value passed when you create the client wins over the matching environment variable. The SDK client for this offering is in beta. The base names are `project` and `workspace_id`, with these spellings per language:

| Language | Project | Workspace ID |
| --- | --- | --- |
| Python, Ruby | `project` | `workspace_id` |
| TypeScript, PHP | `project` | `workspaceId` |
| Go | `Project` | `WorkspaceID` |
| Java | `.project()` | `.workspaceId()` |
| Rust | `.project()` | `.workspace_id()` |
| C# | `GoogleCloudClientOptions.Project` | `GoogleCloudClientOptions.WorkspaceId` |

In Python, for example:

```python
from anthropic import AnthropicGoogleCloud

client = AnthropicGoogleCloud(
    project="my-project-id",
    workspace_id="wrkspc_01AbCdEf23GhIj",
)
```

This client uses those two values even when `ANTHROPIC_GOOGLE_CLOUD_PROJECT` or `ANTHROPIC_GOOGLE_CLOUD_WORKSPACE_ID` holds something else.